**Q: Walk me through what happens once I hand a data processing agreement to the privacy-legal plugin's dpa-review skill.**

The dpa-review skill in anthropics/claude-for-legal follows five steps:

1. It loads the DPA playbook from `~/.claude/plugins/config/claude-for-legal/privacy-legal/CLAUDE.md`. If that file still contains placeholders, it stops and prompts you to run setup.
2. It gets the Data Processing Agreement (DPA) and determines the direction: processor (a customer's DPA) or controller (a vendor's). It asks if this is ambiguous.
3. It reviews the agreement term by term against the appropriate playbook row.
4. It runs a privacy policy consistency check.
5. It outputs a review memo with redlines, saved according to house style.